Before writing error-handling code for a Claude API tool, check where the tool ran. If it ran in your application, nobody else saw the failure, and you have to pass it back yourself. If Claude ran it internally, the API has already placed the error inside the tool's result block and expects no error reply from you. The first kind is a client tool, and its failures travel in a `tool_result` block with `is_error` set to `true`. The second kind is a server tool, which never gets an `is_error` result from your code.